A workspace that a team has used for months on the Claude API will not appear after the company subscribes to Claude through an Anthropic-operated Google Cloud setup. The same goes for its Console settings, and its skills, files, batches and Managed Agents resources all stay behind as well. The cause is that setting up Claude Models on Google Cloud (Anthropic managed) produces a separate, new Anthropic organization. Its workspace IDs, which start with `wrkspc_`, are found in the Claude Console under Settings > Workspaces.